**Our company is on a Team plan. A colleague ran `/code-review ultra` and the review happened right in her terminal session, not in the cloud. What are we missing?**

Check her Claude Code version first. On Team and Enterprise plans, ultrareview (the research-preview, multi-agent cloud review in Claude Code) has three requirements:

- Claude Code v2.1.321 or later
- access to cloud sessions
- usage credits turned on for the organization

On a version earlier than v2.1.321, `/code-review ultra` runs a local review in the session instead, which matches what she saw. After she updates, confirm that the other two conditions are met as well, because all three are needed. She must also be signed in with a claude.ai account.